Priya maintains a Claude Code plugin for her release team and wants her code-review agent to be told apart from an agent of the same name that a colleague's plugin ships. She has been thinking of renaming her agent file to something long and unique.

Claude Code already separates them through the `name` field in the plugin manifest, `.claude-plugin/plugin.json`. That field is the plugin identifier, and Claude Code namespaces every component under it. An agent `reviewer` in plugin `deploy-tools` appears as `deploy-tools:reviewer`.

```json
{
  "name": "deploy-tools"
}
```

Priya should write the name in kebab-case, meaning lowercase words joined by hyphens. It must be non-empty, and it can't contain spaces, `@`, `:`, path separators, control characters, or bidirectional-formatting characters. A name such as `deploy tools` or `team@deploy` breaks those rules.